**Pointed `CLAUDE_CONFIG_DIR` at a temp folder and now my Agent SDK run says `Not logged in`. Fix?**

A Claude Agent SDK run fails this way when `CLAUDE_CONFIG_DIR` is a temp directory and you sign in with a claude.ai login or an `apiKeyHelper` in your user `settings.json`. Pick one of three fixes:

1. **Long-lived token:** if you run the agent yourself under your own Claude subscription, set `CLAUDE_CODE_OAUTH_TOKEN` in `env` to a token from `claude setup-token`.
2. **API key:** set `ANTHROPIC_API_KEY` in `env`.
3. **Config files:** copy the files you sign in through, such as OAuth credentials or the user `settings.json` with its `apiKeyHelper`, from your usual config directory into the temp directory.

Here `env` is the SDK option that sets environment variables for the Claude Code subprocess.